Marco builds a scheduling helper for a greenhouse using Claude on Amazon Bedrock. Growers ask when a crop planted today will be ready, say 45 days or three months out, and he does not want to trust an answer worked out by the model alone.

The Claude Academy course "Claude with Amazon Bedrock" handles this with a tool called `add_duration_to_datetime`. A tool is a function in the application that Claude can ask to run. The course provides this one because Claude isn't perfect at adding a duration to a date and time. The Python function does the arithmetic for various time units, with branches for units such as "seconds", "days" and "months".

Marco adds `add_duration_to_datetime_schema` to the tools array and routes the name in `run_tool`:

```python
elif tool_name == "add_duration_to_datetime":
    return add_duration_to_datetime(**tool_input)
```